**Session cost script for the Claude Desktop on 3P status line (macOS and Linux)**

This `/bin/sh` script is a status line program for Claude Desktop on third-party (3P) on macOS and Linux. It sets and exports `LC_ALL=C`, pulls `total_cost_usd` from the JSON on standard input with `sed`, and prints the amount with two decimal places. While `cost` is missing it exits with code 0 and prints nothing, so no line shows above the message box.

```sh
#!/bin/sh
# Prints, for example: Session cost (estimate): $1.24
LC_ALL=C
export LC_ALL
cost=$(sed -n 's/.*"total_cost_usd":\([0-9.]*\).*/\1/p')
[ -n "$cost" ] || exit 0
printf 'Session cost (estimate): $%.2f\n' "$cost"
```